# Configuration review: proposed settings for a third-party Claude Desktop fleet

An administrator submitted these values for a third-party (3P) deployment moving to v3.1623.0 (2026-10-20).

| Key | Proposed value | Stated goal |
| --- | --- | --- |
| `releaseChannel` | `staggered` | Get fixes sooner |
| `quickEntryDefaultShortcut` | `off` | Remove the shortcut for everyone |
| `isLocalDevMcpEnabled` | `false` | Stop every MCP server |
| `sshHostAllowlist` | Destination hosts only | No change |

**`releaseChannel`.** The value works against the goal. This key, added in v3.1623.0, puts `staggered` devices on releases that Anthropic marks after full rollout on `stable`. They skip intermediate releases and receive fixes later.

**`quickEntryDefaultShortcut`.** `off` means no Quick Entry shortcut, but the key, also new in v3.1623.0, applies only to users who have not chosen a shortcut in Settings. It does not cover everyone.

**`isLocalDevMcpEnabled`.** The goal overstates the effect, because remote servers and org-plugins directory servers continue to run. The release extended `false` to local servers from plugins (your own marketplaces too), to `managed-mcp.json` servers that use `${VAR}`, and in Code to servers in Claude Code's own configuration files. On v3.1623.4 (2026-10-22), a `managed-mcp.json` server with variables only in `env` values runs again, and one with a variable in its command or arguments stays stopped.

**`sshHostAllowlist` (beta).** This blocks approval. One team connects with:

```
ProxyCommand ssh -W %h:%p bastion
```

A breaking change in v3.1623.0 extended the list to jump hosts, so `bastion` must be listed by its `HostName`, as must every `ProxyJump` host. Otherwise the session is refused, with an error naming the missing host.